**In C#, how do I get a plain string out of a Claude response from Amazon Bedrock? `response.Content` is a list of blocks.**

Take each block's `Value`, keep the `TextBlock` ones, and join their `Text`. The client is `AnthropicBedrockClient` from the `Anthropic.Bedrock` namespace, built from `AnthropicBedrockCredentialsHelper.FromEnv()`; the `?? throw` guard handles unconfigured AWS credentials.

```csharp
using Anthropic.Bedrock;
using Anthropic.Models.Messages;

AnthropicBedrockClient client = new(
    await AnthropicBedrockCredentialsHelper.FromEnv()
    ?? throw new InvalidOperationException("AWS credentials not configured.")
);

var response = await client.Messages.Create(new MessageCreateParams
{
    Model = "global.anthropic.claude-opus-4-6-v1",
    MaxTokens = 256,
    Messages = [new() { Role = Role.User, Content = "Hello, world" }],
});

Console.WriteLine(
    string.Join("", response.Content
        .Select(block => block.Value)
        .OfType<TextBlock>()
        .Select(textBlock => textBlock.Text)));
```

This calls Claude Opus 4.6. Models numbered 4.6 or lower don't support API version `2026-10-21`, the latest SDK's default, on Bedrock and can return a 400 error, so pin the last major SDK version before it.